Fifteen Claude models can pace an agentic loop against a developer-supplied token countdown. The Opus models are claude-opus-5-6, claude-opus-5-5, claude-opus-5, claude-opus-4-8 and claude-opus-4-7. From Sonnet come claude-sonnet-5-6 and claude-sonnet-5-5, and from Haiku, claude-haiku-5-5. The Fable entries are claude-fable-5-2, claude-fable-5-1 and claude-fable-5, while Mythos contributes claude-mythos-5-2, claude-mythos-5-1, claude-mythos-5 and claude-mythos-preview. Together they form the supported model list for task budgets, a beta feature of Claude Platform.